**Our API reports span several accounts. Does the API Connections - Automations.app plugin have anything for working out which workspace may see which account?**

Yes. The skill for that is `api-account-permission-planning`, part of the API Connections - Automations.app plugin in the Claude marketplace. Its listing says it designs three things for API reports. One is workspace-to-account/property authorization, meaning which accounts or properties a workspace is authorized to use. Another is multi-account selection, which fits your case of reports that involve more than one account. The third is immediate revocation checks. The listing describes the skill's job as designing these pieces.